Someone who wants to find outdoor routes and points of interest near a location can use komoot, which helps people discover both. For Claude users, that service is available through the komoot connector in the Claude marketplace. Its listing sums up the purpose in one line, "Discover outdoor routes and highlights", and offers an "Add to Claude" link.